**What's the bare minimum in the `auth` object of a workload authorization grant credential, and when does `aud_tenant` come into play?**

Two fields are required for a `wag` credential in Claude Managed Agents (beta, by request):

```json
{
  "type": "wag",
  "mcp_server_url": "https://mcp.example.com/mcp"
}
```

`mcp_server_url` is the server's `https` URL, as declared on the agent. The optional `aud_tenant` identifies your account on the authorization server, for example `acme-prod`. Add it if the server requires one, which typically happens when you have several accounts on one server; the server's documentation tells you which optional fields to set.

Check the values before you submit. `mcp_server_url`, `scope` and `aud_tenant` are immutable, and changing any of them means replacing the credential.